Ingrid keeps a TypeScript dashboard that shows the settings of her organization's Workspaces on Claude Platform. One column maps each possible storage setting to a friendly label, and while upgrading the SDK she finds a value that her mapping lacks. She wonders whether it means that the setting is empty or broken.

The value is deliberate. Version 1.23.0 of the Anthropic TypeScript SDK, released on 2026-12-18, added `none` to the Workspace field `safeguards_storage`, and `none` is there for zero data retention. It is a real setting with its own meaning, so Ingrid should not treat it as missing data or fall back to an "unknown" label. She moves to version 1.23.0 or later, which includes the value, and adds one more entry to her mapping so that `safeguards_storage` of `none` is labeled as zero data retention.